**Why are the AI's answers about my research so generic?**

*Whenever I ask an AI about my project, I get advice that could apply to any lab. I'm starting to think these tools just aren't useful for specialized science. Am I missing something?*

Missing context is the likely cause. Claude Academy's AI Fluency for Scientists (beta) course teaches that AIs tend toward generic answers unless they know about your work. Its remedy has two parts: give the AI what it needs to be helpful, and make that context carry over between sessions. The part titled "Give AI the context and goals it needs" shows how to do both. You finish it with an AI that already knows your research, your methods and your goals, along with five experiments to try with it.